A person can join a Claude for Government organization and receive no seat even though some seat tier still has free seats. This happens when the tier that applies to them is already full, since automatic assignment does not fall back to another tier in that situation. The rule covers two kinds of tier: the one that the person's directory group is mapped to, and the one marked **New members start here** on the Tiers page.